**Google sign-in for Claude Desktop on Vertex AI**

Amara's retail company runs Claude Desktop against Vertex AI, and employees sign in with their Google accounts. She inherited the configuration from a colleague and wants to know why its sign-in setting is reported as invalid.

The managed configuration key involved is `inferenceCredentialKind`, and her file still says `"oauth"`. Claude Desktop v1.40609.0 (2026-08-27) let the key accept `interactive` for Vertex AI, meaning Google sign-in, and deprecated the Vertex `oauth` value in its favor. `oauth` was accepted until October 7, 2026, 12:00 PM Pacific Time. After the cut-off, it is reported as invalid, and the app derives the credential kind from whichever credential fields are present.

To select Google sign-in explicitly, Amara changes the value:

```json
"inferenceCredentialKind": "interactive"
```